`RollingUpdate` is the strategy type for a Helm install of the Claude Enterprise MCP tunnel stack that must run at the tunnel client limit. Paired with `maxSurge: 0` and `maxUnavailable: 1`, it stops an old pod before it starts a new one. The block belongs under the `gateway` key that `values.yaml` already has, and the change then needs to be applied.

```yaml
gateway:
  strategy:
    type: RollingUpdate
    rollingUpdate: {maxSurge: 0, maxUnavailable: 1}
```

With one replica, the cluster has no connection during a rollout, and the outage continues if the new pod can't connect.